**Only our authorization server's metadata was unreadable. The MCP server's document loads fine, and that's the one I edited. Surely my edit applies right away?**

Not necessarily, because the two documents aren't independent. For a Claude Enterprise MCP tunnel connector with a Tunnel OAuth configuration or split metadata, Claude saves the MCP server's metadata and the authorization server's metadata together. If the read of either one fails, Claude can keep using the saved copy for up to 24 hours.

A correction to either document, such as a fixed `resource` value, has to wait in that case, no matter which read failed. You can't clear the saved copy. The shorter timing, a fresh read at sign-in once the copy is more than 5 minutes old, applies only when both reads succeed.